**What's the tightest rule I can write for accepting Claude Tag identity tokens, and what upkeep does it need?**

Pin exact subjects: accept only the full `sub` values of your own agents. This is the strongest form, so use it whenever your use case allows. For a gateway you run, the list must also include the **Control subject**, the reserved test agent used by the console's connection check, which needs a 2xx answer but no access.

Expect to edit the list in two situations. Deleting and recreating a Slack channel creates an agent with a new ID. Sharing a channel with another workspace in your Enterprise Grid, or ending that sharing, can change the agent ID too. Before adding a subject learned from a token or log, check that it starts with your organization's **Subject prefix**, `wimse://identity.anthropic.com/org/<your organization ID>/agent/`.